Whether paperwork stands between you and offering zero data retention (ZDR) to your customers can hinge on how your Claude-based product is used. Where users have no way to direct or prompt the model, begin by finding out if the ZDR terms are needed in your case. Accepting the terms and checking which customers are eligible are both required when you offer ZDR in promptable offerings.